A concert venue's seating agent runs on Claude Managed Agents through the Claude API. It needs a box-office MCP server (a tool server that speaks the MCP protocol) that sits behind OAuth. The developer's first plan is to save a credential somewhere and hand it to the agent, which leaves one more secret to look after.

Workload authorization grants remove that stored secret. They launched in beta on December 8, 2026 for Claude Managed Agents on the Claude API, as part of agent identity. With them, an agent can call an OAuth-protected MCP server as itself, and there is no secret for you to store. The seating agent would reach the box-office server under its own identity.

The beta was not open by default. Using it required requesting access at https://claude.com/form/workload-authorization-grants, so the venue's developer begins with that form.